Model choice, token minimization and streaming are the three main techniques for reducing Claude's response latency, the time taken to process a prompt and generate output.

1. Model choice means selecting a faster model that still fits the use case, such as Claude Haiku 5.5 for speed-critical applications.
2. Token minimization means trimming both the input prompt and the expected output while keeping performance high.
3. Streaming means the model begins returning its response before the output is complete, which improves perceived responsiveness.

These techniques are best tried after a prompt already works well without constraints.